**Q: Can't edit the schema. Quickest way past `Circular $ref detected`?**

Another team owns one tool definition and it's recursive. My five other tools need to run from Claude's code.

**A:** Leave that one tool direct-only. On the Claude API, the `400 invalid_request_error` occurs when a tool with a recursive `$ref` in its `input_schema` lists a code execution version in `allowed_callers`, which is what enables programmatic tool calling (calls made from Claude's container code). Either drop `allowed_callers` from the recursive tool or set it explicitly:

```json
"allowed_callers": ["direct"]
```

Direct calling accepts the schema unchanged. Your other five tools can keep `"code_execution_20260120"` in their own lists and be called programmatically in the same request. The trade-off is that Claude's code can't invoke the recursive tool.